**Q: How long would an unmodified miniprotein binder last in circulation, and can I predict that from its sequence?**

Expect minutes to hours. According to the thresholds reference of Anthropic's binder-gauntlet skill, proteins well below the size of albumin (67 kDa) are renally filtered, with a practical cut-off of about 30–50 kDa. Its examples are ecallantide (7 kDa), with a half-life of 2.0 h, and anakinra (17 kDa), at 4–6 h. As for prediction, there is no validated sequence-to-pharmacokinetics model for non-antibody proteins, although a size-parameterised two-pore PBPK model predicts plasma PK across protein sizes a priori (Li & Shah, 2019). Half-life is set by format, such as Fc fusion, albumin binding or PEG/PAS/XTEN.